**How can I see who in my organization asked for a particular connector?**

The Claude API has a beta organization endpoint for this, called List Connector Request Requesters. Send a GET request with the directory connector's ID in the path:

```
GET /v1/organizations/connector_requests/{directory_connector_id}/requesters
```

The call covers one directory connector, the one identified by `directory_connector_id`, and lists the members who asked for it. The list has one entry per request, and it is ordered newest first, so the most recent request for that connector comes at the top. To check the requesters for several connectors, call the endpoint once for each connector's ID.